A fleet-maintenance software team is writing an onboarding checklist for clients who want a choice over who holds their Claude safety data. The draft repeats "accept terms" and "prepare our organization" under every new client's name.

Those lines belong in a separate list that runs once. The feature is Enterprise Frontier Safeguards (EFS) offered to customers, in beta, which sends eligible customers' safety data to a bucket that you or they hold. Setting up your organization for it is a one-time job with three parts:

1. Accept the terms.
2. Connect your bucket.
3. Create your workspaces.

The company needs Anthropic's approval to offer EFS. On Amazon Bedrock and on Claude Models on Google Cloud (Google managed), the team follows that platform's own setup steps instead.